Airtree's Claude Cowork onboarding course, published through the venture capital firm's Open Source VC library, had been downloaded 700-plus times at the time of Partner Jackie Vullinghs's interview with Anthropic. She said the downloads came from individuals at startups, scaleups, other funds, legal firms and huge enterprise companies. Vullinghs took this as a reminder that the desire to get up to speed on these tools cuts across company stage, sector and roles.